In legal research, Claude's role is fast analysis of source material in bulk: case law, statutes, and legal commentary. From that material it can identify relevant precedents, extract key legal principles, and summarize complex legal arguments. This can significantly speed up the research process, and it allows legal professionals to focus on higher-level analysis and strategy development.